**None of the 11 knowledge work plugins fits my role. How do I make one?**

Anthropic's README for anthropics/knowledge-work-plugins gives two routes for roles and workflows that the collection hasn't covered yet. One is the `cowork-plugin-management` plugin, which helps create new plugins or customize existing ones. The other is to follow the structure that every plugin in the repository shares:

```
plugin-name/
├── .claude-plugin/plugin.json   # Manifest
├── .mcp.json                    # Tool connections
├── commands/                    # Slash commands you invoke explicitly
└── skills/                      # Domain knowledge Claude draws on automatically
```

All of these components are markdown and JSON files, with no code, infrastructure or build steps.